HTTP version fallback in SEP-2575, a Model Context Protocol (MCP) proposal created on 2025-06-18 with Final status, applies to a client that supports both the version before the SEP and a version after it. The client may attempt any new-version request, for example `tools/list` with the `MCP-Protocol-Version` header. A server that supports only the old version returns `400 Bad Request` (or `Unsupported protocol version`). The client then falls back to the old version and performs initialization for future requests.